**Patlytics: patent search as a Claude plugin**

Patlytics is a plugin in the Claude marketplace whose stated scope is "Prior art, claims, and portfolio search." According to its listing, the plugin brings concept-level, AI-native patent search into the assistant, and that search is semantic, not keyword-based. Semantic search matches on the meaning of a query, whereas keyword search matches on the particular words typed.

The listing names four things a user can do through the connector. A user can describe an invention in plain prose and receive the most relevant patents, look up the claims of any patent, search the scientific literature, and pull the patents saved by the user's own organization. Patlytics describes all of this as happening through "structured, predictable tools (not a black box)."

There are five of those tools:

- `find_similar_patents`
- `get_patent`
- `list_portfolios`
- `list_vault_patents`
- `search_npl`

All five are read-only, meaning that they retrieve information and do not change it.

Access is intended for people who already use Patlytics. Each member of an organization signs in with their own account through OAuth, an authorization protocol, and the results returned are scoped to that member's organization.